**Q: I planned to store the `id` of each telemetry destination workspace entry in our database, but the Claude API response doesn't have one. Is it missing by mistake?**

It isn't a mistake. A `BetaTelemetryDestinationWorkspace` entry, which represents a workspace on a telemetry destination's workspace list, has no `id` field. Two other fields identify it when taken together: `telemetry_destination_id` and `workspace_id`. In your database, use that pair as the key for the entry. The same two values make up the path of the beta endpoint that adds the entry, `POST /v1/organizations/telemetry_destinations/{destination_id}/workspaces/{workspace_id}`, where the destination ID looks like `tdst_...` and the workspace ID looks like `wrkspc_...`.